Staff at a public library review transcripts from a reference-desk chat. The service calls `claude-fable-5-2` with `claude-opus-4-8` as backup, using the Claude API's beta server-side `fallbacks` parameter. Librarians want each transcript to mark where one model gave up and another carried on.

Those switch points are in the response content as blocks of type `fallback`, and each names both models. In the Python SDK, the source model's field is spelled `from_`, with a trailing underscore:

```python
for block in response.content:
    if block.type == "fallback":
        print(f"{block.from_.model} declined; {block.to.model} continued")
```

The response holds one such block for each model that ran and declined during this turn. Sticky turns, where the fallback model runs without a switch being marked, carry none. An empty loop therefore doesn't show that Fable 5.2 answered. For that question, check `response.usage.iterations` for a `"fallback_message"` entry.